# PR Steward: an agent for open pull requests

Opening a pull request on GitHub is often followed by more work: a check fails, the branch conflicts with its base, or a reviewer asks for a change. PR Steward is an agent from Anthropic that takes on this follow-up work for a team's open GitHub pull requests. It pushes commits that address review feedback, and it attempts to fix failing checks and resolve merge conflicts. A developer can therefore open a pull request and begin the next change while PR Steward works on what follows. The agent is in public beta on Team and Enterprise plans.

PR Steward belongs to the Claude Ship agents, a group that also includes Code Review and Claude Approvals.

## The working cycle

Each piece of work moves through three stages:

1. PR Steward picks up a problem on GitHub, which is a failing check, a review comment, or a merge conflict.
2. It works on the problem in a cloud session.
3. It reports back on the pull request, where its commits and replies appear.

A pull request that PR Steward is watching carries the label `claude-pr-steward-watching`. During that time the agent does not ask before it acts. Commits are pushed and comments are answered without a confirmation step, so the label tells everyone on the pull request that new commits may arrive from the agent.

## Where its job ends

Approving and merging are outside the agent's intended role, because PR Steward is designed not to do either. A team that wants particular approvals in place before code merges should require them through branch protection.